A system that is deployed, offered, or affects people in the EU/EEA is recorded with `eu_nexus` set to true. Its lifecycle stage goes in `status` as `planned`, `in_development`, `in_production` or `deprecated`. Its EU AI Act role goes in `role` as `provider`, `deployer`, `importer`, `distributor`, `authorized_rep` or `product_manufacturer`. Its risk level goes in `tier` as `prohibited`, `high_risk`, `limited`, `minimal`, `gpai` or `gpai_systemic`. These are the values used in inventory records written by the `/ai-inventory` skill of the ai-governance-legal plugin.